On a freshly wiped laptop, a freelancer sits down to build a film festival's scheduling helper. It should publish the program through a slow script while the organizers keep asking it for blurbs. She wants to know what to get in place before typing any code.

The helper will use async tools in Claude Managed Agents, a beta offering with the header `managed-agents-2026-04-01`. Three prerequisites apply:

- An agent environment.
- The latest version of the SDK, in her case the `anthropic` Python library.
- A credential that the SDK can find, such as her CLI sign-in.

With such a credential available, the Python client is constructed with no arguments:

```python
from anthropic import Anthropic

client = Anthropic()
```

After that she can create an agent whose custom tool is the publishing script, create a session with async tools turned on, and write the event loop.